An operations analyst keeps an inventory of the add-ons her team uses with Claude. For a market data add-on, she has to record how many tools it brings and the exact name of each.

The FMP plugin's page in the Claude marketplace lists 24 tools:

```
ESG
Fundraisers
analyst
calendar
chart
commitmentOfTraders
commodity
company
crypto
directory
discountedCashFlow
earningsTranscript
economics
etfAndMutualFunds
forex
form13F
indexes
insiderTrades
marketHours
marketPerformance
news
quote
search
secFilings
```

She copies the capitalization as shown. `ESG` is all capitals, `Fundraisers` begins with a capital, and the other 22 names begin in lowercase, with multiword names such as `commitmentOfTraders` joined without spaces. These tools are the suite through which FMP provides real-time and historical financial data.